When an electric-car charging finder looks up nearby stations, its eval transcripts show the lookup as though the assistant had spoken a blob of JSON, and the station list as though the driver had typed it. The developer logged everything under two speakers.

The hillclimb state schema (v2), used by Claude Platform's eval report, models a transcript as `Turn` objects with five roles: `"system"`, `"user"`, `"assistant"`, `"tool_call"` and `"tool_result"`. The last two are dedicated to tool activity. On those turns, the `content` string holds pretty-printed arguments or results, and the optional `name` field holds the tool name:

```json
[
  { "role": "tool_call", "name": "find_chargers", "content": "{\n  \"city\": \"Leeds\"\n}" },
  { "role": "tool_result", "name": "find_chargers", "content": "{\n  \"stations\": 4\n}" }
]
```

Since `content` is a string, the arguments are serialized first and never placed there as a nested object.